Is `max_tokens=16000` compatible with a thinking budget of 20000 tokens on Claude Haiku 4.5? In an ordinary Claude API request with manual extended thinking (`type: "enabled"`) it is not, because the budget has to be the lower number. The pairing becomes valid once thinking is interleaved between tool calls, which manual mode enables through the `interleaved-thinking-2025-05-14` beta header. In that case the budget is shared by every thinking block across the whole tool-use loop, counted as a single assistant turn. The field holding that budget is `budget_tokens`, which Claude 4.7 and later models do not support.